**Which comes first: the Anthropic federation rule or something on the SPIRE side?**

*I opened the Claude Console and realized I don't know what identity my service has.*

Start by finding or creating the workload's SPIRE registration entry. That entry maps runtime selectors (for a Kubernetes pod, typically its namespace and service account) to a SPIFFE ID, a URI of the form `spiffe://<trust-domain>/<path>`. Each workload that calls the Claude API through Workload Identity Federation with SPIRE needs one. If your service is already registered, note the SPIFFE ID it has now. If it isn't, register it. That ID is the value you use in the federation rule's `subject_prefix`.